An IT administrator at a university knows her department has dozens of Claude keys, yet her first request for the list showed just twenty. She suspects some have gone missing.

The cause is the page size. The Claude API's List API Keys endpoint (`GET /v1/organizations/api_keys`, in beta) returns `20` items per page unless told otherwise. The `limit` query parameter changes that number, and it accepts values from `1` up to `1000`.

```bash
curl -G https://api.anthropic.com/v1/organizations/api_keys \
    -d 'limit=1000' \
    -H 'anthropic-version: 2026-10-21' \
    -H "Authorization: Bearer $ANTHROPIC_API_KEY"
```

With `limit=1000`, she gets the largest page allowed. A list longer than one thousand keys still spans several pages, and the response's `has_more` field tells her whether another page remains.